# Allow for 30 days (file deletion)

**Allow for 30 days** is an option on the prompt that appears before Claude deletes files in a folder, in a Claude tab scheduled task in Claude Desktop on third-party (3P). Where the administrator has a time limit, the option uses that number of days. The approval covers the folder and its subfolders until the date shown. The option appears only for a folder chosen on the task itself, and it isn't offered when the task's permission mode is **Auto**.